`allow`, `restrict` and `channel_only` are the `type` values of `guest_policy`, the Claude Tag API setting (beta, Claude Enterprise organizations only) for Slack channels that have a guest.

| Value | Name in claude.ai | Effect |
| --- | --- | --- |
| `{"type": "allow"}` | **Full access** | Claude answers. |
| `{"type": "restrict"}` | **Restrict** | Claude doesn't answer. |
| `{"type": "channel_only"}` | **Channel only** | Claude answers with only the Bundles attached to the channel itself. |

A request that sets `channel_only` returns `400` when that option isn't available to the organization.